**Should 500 and 503 get separate handling in my Claude Tag API client?**

No, they share one path. A `500` is an internal error and a `503` is usually temporary. For both, resend the same request unchanged with exponential backoff, and cap the number of retries.

The distinction that matters in this beta API for Claude Enterprise organizations is the kind of request. Leave these out of the plain resend path:

- A request that creates a Claude Tag Bundle.
- A request for a Bundle's repositories or plugins. Read the list again to see what was stored, and retry with backoff only if you still need the change.

If every retry fails, stop retrying and look into the cause.